**Blocked at the door while signed in**

Tomás consults for a bike-rental startup and also has his own Anthropic organization for side projects. He opens the page for connecting the startup's Google Cloud project and is told that he lacks the rights.

The message is “Admin access needed”, shown by Claude Platform's Verification Portal, where AWS accounts, Google Cloud projects and Azure subscriptions are linked. Tomás starts by checking which organization he is signed in to, since it must be the one that he wants to link from. Three outcomes are possible:

* He is in the wrong organization, so he opens the portal in the right one.
* He is in the right organization and has a role that can link accounts, so he clicks **Try again**.
* He is in the right organization without such a role, so he asks someone who has it to link the account.